A high school government teacher assumes that juniors must already know how to question where a document came from, since they are old enough to have met the skill years ago.

The social studies reference in Anthropic's `k12-lesson-differentiation` skill tells Claude not to assume that. It defines sourcing as asking "who produced this, why, and under what conditions?" and calls it the foundational disciplinary skill, the prerequisite for contextualization and corroboration. Claude is told to treat sourcing as a taught routine rather than an assumed capacity. The reason given is that disciplinary thinking skills do not follow a strict grade-level progression. What matters for these juniors is whether the routine has been explicitly taught, not which grade introduced it.